**Four terms for operators of Claude agents (Messages API)**

These definitions apply to models that support mid-conversation system messages, such as `claude-opus-5-6`, `claude-sonnet-5-6` and `claude-fable-5-2`.

**Operator priority.** The weight an instruction gets from its role. `claude-opus-5-6` follows instructions written in a `user` message, but it reads them as the end user speaking. A `system` message is read as the application operator speaking, and in a conflict between the two, the system instruction takes precedence.

**Mid-conversation system message.** A `{"role": "system"}` entry placed inside `messages` at the point where it begins to matter. It gives operator priority to facts too volatile for the cached prefix: a note on how fresh some data is, a deadline for the session, a change in which tools are available. It also reports what the application has noticed, such as edited files on disk, an auto-approve setting that the user flipped, or a token budget that has dropped under a threshold.

**Turn-scoped system message.** A system message that renders for a single turn and costs nothing afterward, while the history itself keeps every entry. A harness that nudges the model after each batch of tool results ("the user hasn't heard from you in a while") uses it so that the model sees the latest nudge alone instead of a growing stack of copies.

**Mode switch.** A session-level setting announced through a system message, granting standing consent to something expensive, for instance launching multiagent workflows automatically. The announcement is followed by a brief refresher every several turns, and by an exit notice once the mode is switched off.